**Forum thread: "My manual search returns big results. Can I change them before Claude gets them?"**

**Question.** I use the TypeScript SDK's `toolRunner` with `claude-opus-5-6` and a tool called `searchManuals` that looks through product manuals. I want prompt caching on its results. Do I have to give up the runner and write the loop myself?

**Accepted answer.** You can keep the runner, which is in beta. Editing tool results before they go back to Claude is supported in TypeScript and has two uses: transforming a tool's output, and attaching metadata such as `cache_control` with the value `{"type": "ephemeral"}`, which enables prompt caching on the result.

```typescript
const runner = client.beta.messages.toolRunner({
  model: "claude-opus-5-6",
  max_tokens: 1024,
  tools: [searchManuals],
  messages: [{ role: "user", content: "How do I reset the thermostat?" }]
});

for await (const message of runner) {
  const toolResultMessage =
    message.stop_reason === "tool_use" ? await runner.generateToolResponse() : null;

  if (toolResultMessage && typeof toolResultMessage.content !== "string") {
    for (const block of toolResultMessage.content) {
      if (block.type === "tool_result") {
        block.cache_control = { type: "ephemeral" };
      }
    }
  }
  console.log(message.content);
}
```

Two guards matter. The stop-reason test limits `generateToolResponse()` to turns that called a tool, and the `typeof` test rules out string content before the blocks are iterated.

**Follow-up.** Nothing is pushed after the edit. Is a `pushMessages` line missing?

**Reply.** It is not. The object you receive is the tool response the runner has cached, so your in-place change is what gets sent. The runner appends the assistant message and that mutated response automatically.

**Another comment.** Check the language before copying this elsewhere. The C# runner does not currently support editing results, and the Go runner cannot change the outer `tool_result` block.